**Am I right that reorganizing pages with PDF Tools leaves my original file alone?**

Yes. The page organization tools in PDF Tools, the Claude marketplace plugin, keep the original intact by saving the organized output as a new file. Changes written to the same file are handled differently: the plugin's listing describes "automatic backup behavior for same-file mutations," that is, backups for edits that alter the existing file. PDF Tools also tracks the active document and keeps edits local to your machine. Organizing pages therefore gives you a separate file, while same-file edits are covered by automatic backup.